**Q: To use my own session code in the Zoom Cobrowse SDK, I just pass `customPinCode` to `session.start`, and it has to be six digits like Zoom's. Correct?**

Not quite, on either point. The feature is called Bring Your Own PIN (BYOP), and it replaces Zoom's auto-generated 6-digit PIN with a code that your app generates, which can be 1-10 characters of letters and numbers. According to the Zoom plugin's get-started guide (anthropics/knowledge-work-plugins), it takes two steps. First, include `"enable_byop": 1` in the payload of the JSON Web Token (JWT) used for authentication. Second, pass the custom PIN when starting the session:

```javascript
session.start({
  customPinCode: 'MYPIN123',
  sdkToken: token
});
```

The agent then enters your custom PIN to connect.